A game-studio tooling company resells a Claude-based dialogue writer through Amazon Bedrock. One developer is building an internal queue for conversations flagged as possible misuse and is hunting for somewhere to fetch them from.

Under Enterprise Frontier Safeguards (EFS), which keeps retained prompts and responses in customer-controlled storage, these flags are called Safety Cases. For platforms on Amazon Bedrock they come only as files. When automated review finds possible misuse, a Case file listing the flagged transcripts appears in the storage bucket under `review-cases/`.

The queue should therefore read from that prefix. Whoever holds the bucket reads the transcripts, investigates, and saves a response as `review-responses/CASE_ID.json`, using the Case's ID, within 7 calendar days of the Case's arrival. If Cases go unanswered and Anthropic can't reach the platform, that end customer might lose access to the models EFS covers.